**Troubleshooting: thread costs don't add up to the session cost (Claude Managed Agents)**

*Symptom.* A reporting job for a multi-thread Claude Managed Agents session reads `list_cost` from each thread's `usage` field and adds the values. The sum differs from the `list_cost` on the session object's `usage` field.

*Cause.* The mismatch is expected, for two reasons. The session figure includes session running time in addition to what the threads report. Each figure is also rounded independently, so small differences accumulate when thread values are added together.

*Fix.* Report the session-level figure, because it is the authoritative one. Read it from the session object's `usage` field, or from the `session.usage` event, which is a cumulative snapshot carrying the same totals. Each thread's own `usage` still offers a per-thread `list_cost` and `active_seconds`. Use those to look at an individual thread, and don't rebuild the session total from them.

*Related symptom: summed thread time exceeds session time.* The session's `active_seconds` counts a period only once even when several threads were active during it. Adding per-thread `active_seconds` for threads that ran concurrently counts shared periods repeatedly. Runtime cost is priced on the session-level value with overlap counted once, so that is the value to use when explaining a runtime charge.

*Related symptom: no usage event ever arrives.* Check which stream the job listens to. A child thread's own stream never carries `session.usage`. The event is delivered on the session stream and appears in the session's events list:

```
GET /v1/sessions/{id}/events/stream
GET /v1/sessions/{id}/events
```

Once the listener is on the session stream, it also sees the final cost of work that ran into a budget cap, without fetching anything else.